An immediate exit with `authorization denied` is what the server of the Claude Code iMessage plugin does when it has no access to the Messages database, `chat.db`. macOS TCC guards that file. The fix is Full Disk Access for the app that launched bun, whether that is Terminal.app, iTerm, Ghostty or an IDE. It can be granted by choosing **Allow** on the prompt shown at the first read, or manually by adding the terminal under **System Settings → Privacy & Security → Full Disk Access**.